A museum has Claude write captions for its digitized collection in bulk, and a small script collects the finished text. The developer searches for a dedicated download permission and finds none. On Claude Platform on AWS, that right belongs to the IAM action `GetBatchInference`, which covers two routes: `GET /v1/messages/batches/{id}` for the batch's metadata and `GET /v1/messages/batches/{id}/results` for its output. Granting `aws-external-anthropic:GetBatchInference` lets the script check a batch and fetch the captions. The script may even have the permission already. Three managed policies, `AnthropicReadOnlyAccess`, `AnthropicInferenceAccess` and `AnthropicLimitedAccess`, contain `Get*` wildcards that match this action, so a principal holding any of them can read batch results as well as metadata.